**One registry value for many profile folders**

Chloe needs a single policy that points Claude Desktop to an `ssh.exe` inside each employee's profile, although every profile path differs. Claude Desktop 4.4212.0 or later supports this as a per-user OpenSSH client on Windows devices with one user.

After installing the client and updating the app, she allows the client and the `ssh-keygen.exe` beside it in application control policy. Then she sets two values in machine policy (`HKLM\SOFTWARE\Policies\Claude`):

- `sshTransport`: `system-openssh`
- `sshClientPath`: `%LOCALAPPDATA%\Programs\Git\usr\bin\ssh.exe`

The path must start with `%LOCALAPPDATA%\` and be written as `REG_SZ`, not `REG_EXPAND_SZ`. She reads it back from the registry to check that her deployment tool didn't expand the variable. The user can replace a client in that folder, so Program Files is preferable where packaging allows it.